# Annotated commit log: porting a desktop automation agent to Claude Sonnet 5.6

The agent ran on Claude Sonnet 5.5 and drives a screen through computer use. A second service in the same repository uses the advisor tool. Each commit below carries the reason behind it.

**`Replace computer_20251124 with computer_toolset_20260801`**
Claude Sonnet 5.6 responds to the `computer_20251124` tool with a 400 error, although Claude Sonnet 5.5 accepts that tool on Amazon Bedrock. Computer use on Claude Sonnet 5.6 requires the toolset.

**`Update the agent loop for the toolset`**
Swapping the identifier is only part of the move. The loop that runs the agent needs updating too, so this commit ships with the previous one.

**`Change the advisor from Claude Sonnet 5.5 to Claude Sonnet 5.6`**
The advisor tool is in beta, and its list of accepted advisors is shorter on Claude Sonnet 5.6. Naming Claude Sonnet 5.5 as the advisor produces a 400 error. Claude Sonnet 5.6 can serve as its own advisor, which is the option chosen here.

**`Gate tool changes on conversation start`**
When a request sends a thinking block back, the API checks that the tools, system prompt, and messages before it are unchanged. A fix that alters the tools, like the computer use swap, therefore belongs in new conversations. This commit keeps such fixes out of ongoing ones.

**`Stop dropping empty thinking blocks from saved history`**
The history serializer skipped any block with no text. On Claude Sonnet 5.6, omitting an empty thinking block can fail the same check, and a Messages API request that fails it returns a "bound to a different conversation" 400 error by default. The serializer now stores thinking blocks whether or not they contain anything.